Newly moved from customer support into product management, Dana knows the problem her users face but isn't sure what questions a spec should answer or how to divide it into sections. She wishes someone experienced would ask her the right things and then organize her answers.

The `/write-spec` skill in Claude Cowork does this. It ships in the Product Management plugin along with other spec-writing skills, and it is already structured to interview the product manager on a problem statement and then draft a structured, sectioned PRD (product requirements document). Dana adds the Product Management plugin in Cowork and uses:

```
/write-spec
```

She brings her problem statement, answers the interview questions, and reviews the draft that follows. If her admin manages plugins and this one isn't available yet, she can skip it and ask Cowork for the interview and the draft in an ordinary prompt.